Nadia scouts startups for an angel group. She asks for an agent that runs every day and reports funding news from the past two weeks, without noticing that Tuesday's report would mostly repeat Monday's.

Anthropic's launch-your-agent skill, which builds on Claude Managed Agents, catches this with its cadence vs lookback consistency check. Cadence is how often the agent runs, and lookback is the window of data it covers. When the two disagree, as with a daily run and a 14-day lookback, each run yields mostly repeated content.

The skill resolves the mismatch on the spot and does not defer it silently. It asks one question with three options: a shorter window, a less frequent run, or a memory store that tracks what has already been reported. The third option lets Nadia keep both the daily run and the 14-day window.